**My `claude -p` script printed Claude's answer but the process didn't exit right away. Is it hung?**

Probably not. In Claude Code's non-interactive mode (`claude -p`), the run can stay open after Claude has finished its turn and stdin has closed, because it is waiting for background work that Claude started. That work includes background commands, background subagents and workflows, Monitor watches, and pending `/loop` wakeups.

Each kind has its own waiting rule. By default, Claude Code stops background work 10 minutes after Claude's most recent turn, although a running background command from the main conversation or a pending self-paced `/loop` wakeup can keep work going past that point.